Whether a renamed item in the Anthropic TypeScript SDK needs a deprecated alias depends on whether it ever shipped. A released name that is renamed or removed survives as an alias whose deprecation points to the replacement, while an unreleased name is changed outright. Behavior that users might rely on is held until a deprecation cycle or the following breaking release (a major version, or a minor one under 1.0). The `CLAUDE.md` file of the `anthropic-sdk-typescript` repository sets out these rules.